**Q: Hi! I noticed a few cookies starting with "intercom" on claude.ai. I never signed up for anything by that name, so what are they doing there?**

Intercom is a third party that sets three cookies on anthropic.com and claude.ai. Anthropic counts them as necessary cookies, its category for basic functionality of the Services, so they cannot be refused.

Anthropic writes their names with a `#######` ending. `intercom-device-id-#######` is for functionality and security and lasts 9 months. The other two, `intercom-id-#######` and `intercom-session-#######`, are listed for support preferences, and each has a lifespan of 1 week.